On a train with patchy Wi-Fi, Tomás tests his Rust chatbot for a bike rental shop. When the connection drops, it shows a low-level network message that never says which step broke.

He can copy the request chain from the Rust client in the Model Context Protocol (MCP) tutorial "Build an MCP client". Its `request_model` method calls Anthropic's Messages API like this, where `base_url` is the API address and `request` holds the model, token limit, history and tools:

```rust
let response = self
    .http
    .post(format!("{}/v1/messages", base_url.trim_end_matches('/')))
    .header("x-api-key", api_key)
    .header("anthropic-version", ANTHROPIC_VERSION)
    .json(&request)
    .send()
    .await
    .context("Anthropic request failed")?;
```

The chain sets both headers, serializes the request as JSON, sends it and awaits the response. The final `.context("Anthropic request failed")?` labels a failure to send and passes it up to the caller, so Tomás can tell that the call to Anthropic was the step that failed.